You do not have to send a prompt twice to see both the response headers and Claude's reply. In Python, one call can serve both purposes: the object it returns has a `headers` attribute for values such as `request-id`, and it can also be turned into the usual `Message`. The Anthropic SDK pieces involved are `.with_raw_response` on the request side and `parse()` on the result.

```python
import anthropic

client = anthropic.Anthropic()

raw = client.messages.with_raw_response.create(
    model="claude-opus-5-6",
    max_tokens=1024,
    messages=[{"role": "user", "content": "Hello"}],
)
print(raw.headers.get("request-id"))
message = raw.parse()  # same Message that messages.create() returns
```